# Troubleshooting: an `@` reference in Claude Code didn't include the content

**Symptom:** You mentioned a path with `@` in a Claude Code prompt, expecting its text to be in the conversation immediately, and it wasn't.

**Cause 1: the path is a directory.** A reference such as `@src/components` supplies the listing of files in that directory. The contents of those files are not part of it. Reference the individual files if you want their text.

**Cause 2: the file is too big.** Claude Code includes a file's content when it fits the Read tool's token limit, 25,000 tokens by default. Text files over 256KB are left out.

**Cause 3: a `Read` deny rule matches the path.** Such a rule blocks specific paths, and Claude Code does not include a file that the rule matches.

**Cause 4: file mentions are disabled.** Check whether `CLAUDE_CODE_DISABLE_FILE_MENTIONS` is set to `1`. With that value, `@` references include neither file contents nor directory listings. Claude receives the paths you referenced, plus a note telling it to read them with its file tools. Look for the variable in three places:

* your shell environment
* the `env` block of user settings
* the `env` block of managed settings

Project and local settings can be ruled out, because Claude Code ignores the variable there. It also requires Claude Code v2.1.299 or later.

The variable may have been set on purpose: it makes matching `PreToolUse` hooks run before Claude opens a referenced path with a tool such as `Read`.